Array items in Claude JSON outputs, the structured outputs mode that returns schema-matching JSON, can cause an early end when their last property is long free text such as a note. The array may then stop after its first item. Two schema changes address it. Make the free-text property required, allowing `null` if the input might lack it, and list a short required property after it.